**Owner setting for personal cloud environments in Claude Code on the web**

Claude Code on the web received an Owner setting in the Claude Code 2.1.347 release, for Team and Enterprise plans. The setting turns off personal cloud environments. When an Owner uses it, members can start new sessions only in environments that are shared with the organization.